Every afternoon, a communications manager copies paragraphs out of a shared document and messages out of a team thread, pastes them into an AI assistant, then pastes the answer back. Twice this week she left out a message that mattered, and the reply missed the point.

Anthropic's article "What is Model Context Protocol? Connect AI to your world", dated October 31, 2025, described this habit. It argued that AI models are only as good as the context provided to them. It said that copying and pasting between tabs, whether in Google Drive, Slack or an IDE (a developer's code editor), is slow, manual and risks leaving out important context. The article presented the Model Context Protocol (MCP), an open standard for connecting language models to external systems, as the solution, so that an assistant can access the data and tools it needs.